**Q: If raw recording won't start on my Zoom Meeting SDK bot, I assume the suggested next step is cloud recording?**

Cloud recording is actually the last resort. The Zoom plugin's Meeting SDK Bot (Linux) guide tries three methods in a fixed order, all through the `IMeetingRecordingController` obtained from `meetingService->GetMeetingRecordingController()`. Raw recording, which gives the bot access to raw audio and video streams, comes first. Local recording to a file is second, and cloud recording is third. The `startRecordingWithFallback()` function returns as soon as one method starts successfully. If none does, it writes an error to `cerr`:

```cpp
cerr << "[RECORDING] All recording methods failed" << endl;
```